**I'm pretty new to this. I heard that Anthropic's webapp-testing skill has Claude write Python scripts to drive the browser, and that it ships with something to handle my dev server. Did I get that right?**

Yes on both counts. The webapp-testing skill in the anthropics/skills GitHub repository tells Claude to test local web applications by writing native Python Playwright scripts. It also bundles a helper, `scripts/with_server.py`, which manages the server lifecycle and supports multiple servers, such as a backend and a frontend together.

The work is divided between the two pieces: `with_server.py` looks after the servers, and the Playwright script carries the browser automation. Before using the helper, Claude is told to check its usage:

```bash
python scripts/with_server.py --help
```